**Why Claude can approve an unreviewed change**

An unreviewed change can receive Claude's approval on a GitHub pull request, and this is one way a merge can happen without human review. A team that wants a review beforehand should let Claude approve only after Code Review, the Claude Ship reviewing agent, passes. In Claude Approvals, which Team and Enterprise organizations can use in public beta, the policy rule setting that permits the unreviewed approval is `claude: approves`.